**Backfilling a week of Claude Code usage in Python, step by step**

A seven-day report needs at least seven requests, because the Claude Code Analytics API has a one-day scope: the required `starting_at` string takes a UTC date as YYYY-MM-DD, and the response covers only that date. The script below calls the endpoint with the Python `requests` library and a Console Admin API key. Keys scoped to a single workspace don't work with this Admin API endpoint.

1. Generate each date in the range and format it as YYYY-MM-DD.
2. Send the first request for that date with `limit`, the optional number of records per page. It defaults to 20 and accepts up to 1000.
3. Collect the records in the top-level `data` array.
4. While `has_more` is `true`, request again with `page` set to the `next_page` value that just came back.
5. Move to the next date once `has_more` is `false`.

```python
import os
from datetime import date, timedelta
import requests

URL = "https://api.anthropic.com/v1/organizations/usage_report/claude_code"
HEADERS = {
    "anthropic-version": "2026-10-21",
    "x-api-key": os.environ["ANTHROPIC_ADMIN_KEY"],
}

records = []
for offset in range(7):
    day = (date(2025, 9, 8) + timedelta(days=offset)).isoformat()
    params = {"starting_at": day, "limit": 1000}
    while True:
        body = requests.get(URL, headers=HEADERS, params=params).json()
        records.extend(body["data"])
        if not body["has_more"]:
            break
        params = {"starting_at": day, "page": body["next_page"]}
```

The `page` value is an opaque cursor, meaning a token that the server issues and the client sends back unchanged. The script never builds or parses it. Responses include only data older than 1 hour, so a range that ends on the current UTC date lacks the most recent activity.